# Briefing: Claude for Outlook reaches general availability

**The announcement.** On December 16, 2026, Anthropic published "Advancing Claude for Microsoft 365", which said that Claude for Outlook was generally available on all paid plans. Outlook joined three existing Claude add-ins, those for Excel, PowerPoint and Word. The same post also reported a redesign of redlining in Word and improvements to how Claude builds decks in PowerPoint.

**What the Outlook add-in does.** Anthropic describes two everyday jobs for Claude in Outlook: helping a user catch up on unread email, and drafting replies.

**What the update changed for email.** With the December 16, 2026 update, a user can tell Claude that a draft doesn't match the way they write. Anthropic's examples are a draft that is too formal and one that is too long. The user can then save that feedback so that it carries over to future email drafts.

**What the update changed for meetings.** Support for recurring meetings was added to Claude for Outlook in the same update.

**How admins get it.** Installation of the Claude add-ins runs through the Microsoft 365 admin center. Outlook has a listing of its own there, separate from the single listing that covers Excel, PowerPoint and Word. An admin who wants Claude in all four applications therefore has two listings to work with.